Saved prompts, variables, and evals from the older Claude Console prompt tool are unsupported at platform.claude.com/playground, the updated version. They belonged to the legacy Workbench (platform.claude.com/workbench), for which August 17, 2026 was set as the end of access. Anyone wishing to retain that data was directed to two export locations: the banner, and Organizational Settings.